**What do "Security posture events" actually contain?**

*A coworker mentioned "Security posture events" on Claude Platform. Are these scan results, alerts, or something else?*

They are audit records of attestation changes. An attestation is the value that your organization records for a security control on the Security posture page, such as Completed or Accepted risk. Changes to attestations are logged as activities in the Activity Feed, which you read through the Compliance API. The activity type is `org_security_control_attestation_updated`.

You can ingest these activities into a security information and event management (SIEM) system. They describe changes, and the feed does not record every one, so get current control results from the Security posture results endpoint.